**Pairing session: "But my JSON is identical"**

Two developers look at a Claude API response from `claude-opus-5-6`, sent with the beta header `thinking-binding-controls-2026-08-01`. Its `input_transformations` array holds entries with reason `prefix_binding_mismatch`, meaning the content before a thinking block isn't what the block recorded.

**Ines:** What did you compare?

**Tomas:** The last two requests, top to bottom.

**Ines:** Take the first entry's `path` as your boundary. Compare `system`, `tools`, and the messages up to that point with the conversation as it stood when Claude wrote that block. Is every thinking block on the list?

**Tomas:** No, only the later ones.

**Ines:** If all of them were, I'd begin with `system` and `tools`. You still see no difference?

**Tomas:** None.

**Ines:** Then three things are worth checking. An image or document URL may now serve different content. An MCP server may have changed its tool list. Or a thinking block was left out, moved, or put back.

**Tomas:** We call the API through a third-party library.

**Ines:** Your logs show what you handed it. Compare that with what it actually sends. If they differ, its maintainer needs to hear about it.

**Tomas:** Staging keeps no request logs at all.

**Ines:** Resend the request there with `thinking.block_binding.prefix_mismatch_behavior` set to `"error"`. The 400 error may include a sentence saying what differs, though sometimes it has none.

**Tomas:** Our other service shows no errors, and it doesn't involve Claude Code. I only suspect it.

**Ines:** Capture the request bodies for one conversation that has a compaction or a tool change. Diff each body against the previous one, with the new turns left out.